Daniel runs infrastructure for a small online shop, and there is one command that Claude Code should never execute on his machine, even if he asks for it himself while tired at midnight. A confirmation prompt isn't firm enough, because he might approve it.

The mechanism for "never run the action" is `permissions.deny`. In Claude Code's auto mode, a classifier reviews tool calls in place of routine permission prompts, but a deny rule blocks a matching call before the classifier is consulted. Neither the classifier nor user intent can override it. Daniel adds a rule for the command under `permissions.deny` in his settings.

Two softer options exist for other boundaries. `permissions.ask` prompts by default before a matching action, and a boundary stated in conversation can be lost if context compaction removes the message.